**scVI/scANVI troubleshooting: poor mixing and over-correction**

The scVI/scANVI troubleshooting table in the scvi-tools skill of Anthropic's bio-research plugin covers two opposite outcomes of single-cell RNA-seq integration. When batches are not mixing, it names too few shared genes as the cause and recommends using more highly variable genes (HVGs) and checking gene overlap. When over-correction occurs, the cause it gives is that biological variation has been removed, and the solution is to use scANVI, the semi-supervised model, with labels.